**Is there anything in the Zoom plugin for Claude that helps when a web meeting embed won't join? Our users keep timing out in the browser.**

Yes. The Zoom plugin, a partner-built plugin in Anthropic's knowledge-work-plugins GitHub repository, includes a Meeting SDK web reference titled "Web: Joining Meeting Timeout / Browser Restriction". It covers two related problems: joins that time out, and joins that fail with a message about browser access being disabled. The reference lists the error messages commonly reported, a set of quick questions to ask the affected user, common root causes and four practical debug steps. You will find it in the repository at `partner-built/zoom-plugin/skills/meeting-sdk/web/references/web-timeout-browser-restriction.md`.